Self-hosted environments for Claude Code are not what Anthropic recommends for most enterprises. Anthropic's August 2026 announcement strongly recommends its hosted offering for most of them, citing operational simplicity with no infrastructure to run or maintain. The self-hosted option is meant for teams whose network, tooling or compliance requirements call for keeping agent execution on infrastructure they control, and Anthropic tells such teams to plan to staff engineering to own setup and ongoing maintenance.